A bootcamp instructor updates his tools the night before class and wants to see what changed without leaving the terminal. He also has several values to put into one setting and would like to enter them in a single command.

Claude Code 0.2.37 brought an answer to each. In Claude Code, Anthropic's terminal coding tool, a new command displayed release notes at any time:

```
/release-notes
```

The `claude config add/remove` commands also began accepting multiple values separated by commas or spaces, so he could list all his values together in one add or remove command. Anyone following his notes on a later release should know that version 1.0.7 deprecated the `claude config` commands in favor of editing `settings.json`.